Enterprise Frontier Safeguards (EFS), Anthropic's beta Zero Data Retention offering for Claude's most capable models, encrypts data with one of two keys: your own key, which is the recommended choice, or an Anthropic-managed key. The default Anthropic managed option, where Anthropic provides the storage, supports the same pair and can use an Anthropic-managed key or your key.